A Model Context Protocol (MCP) client that no longer wants the result of a request it already issued can say so with a notification. Under version 2026-07-28, the message identifies the earlier request by ID and means that the result will go unused, so work tied to that request SHOULD stop. The method name is `notifications/cancelled`, and the schema type is `CancelledNotification`. Server use of it is limited to ending a `subscriptions/listen` stream on the stdio transport.